**I'm moving a live conversation up to a stronger Claude model. Surely it can read whatever the previous model thought, so is there anything to check?**

Check two things. First, find out whether the new model reads the old model's thinking blocks. With preserved thinking, the feature that decides which earlier blocks Claude can use, a model reads only some other models' blocks, and even a move to a more capable model can drop the reasoning. Compatibility can run one way: Claude Fable 5.1 reads Claude Opus 5.5's blocks, but Opus 5.5 can't read Fable 5.1's. Such a drop isn't an error.

Second, review your thinking setting. If the new model doesn't accept the thinking type you send, the Claude API returns a 400 error.